**Diagnosing a session that never started**

It is Rafael's on-call week, and a developer reports that her Claude Code session on the company's servers died before doing any work. Rafael suspects it couldn't download the organization's central settings, and he wants evidence before paging the network team.

The company uses Claude Code self-hosted environments (public beta on Team and Enterprise plans), where a runner process executes cloud sessions. When the runner image's `managed-settings.json` sets `forceRemoteSettingsRefresh` to `true`, a session whose fetch of server-managed settings fails doesn't start. To confirm that cause, Rafael reads Claude Code's last output, either in the session or in the runner's log, and looks for this text:

```text
Your organization requires remote managed settings to load, but they could not be loaded.
```

He should also check whether it was a Claude Tag channel session, since those fail to start whenever the key is set.